**`src/bot.ts` awaits the turn**

`src/bot.ts` in the Chat SDK × Claude Managed Agents quickstart (anthropics/claude-quickstarts) awaits the agent's turn rather than firing and forgetting. The reason lies in the web adapter of Vercel's Chat SDK: its response stream stays open only until the handler returns, so returning early closes the one channel the reply can travel on. The Chat SDK's Slack and WhatsApp adapters call for the opposite approach, which is to acknowledge the platform webhook within seconds and post through the platform's API later.